**Do I need to sign out and back in to look at a different workspace in the Claude Console?**

No. The Claude Console has a workspace picker in the sidebar for moving between workspaces, which are the divisions an organization uses to separate projects, environments or teams. To get to the picker, open a page that belongs to a workspace. Files, at `platform.claude.com/files`, is one such page. From there, use the picker to select the workspace you want. If you're an organization user or developer and need a workspace you haven't joined, an admin has to add you to it.